`claude plugin tag --dry-run` previews a Claude Code plugin release and creates no git tag. The plan that it prints has five parts: the plugin name, the version along with the file it came from, the matching marketplace entry when there is one, the tag name, and the `git tag` and `git push` commands that a real run would execute. This example previews the tag for a plugin in a marketplace checkout:

```bash
claude plugin tag plugins/formatter --dry-run
```